Pattern 10, "Same keywords, different theorem", is a check in the verifier patterns file of Anthropic's math-olympiad plugin. It is used when a cited theorem has the right words but the fit feels off. The verifier states precisely what the proof needs and what the theorem gives, comparing pointwise vs averaged, uniform vs a.e., and finite vs asymptotic. Sometimes the weaker version is enough and the check closes a gap; sometimes the gap is real. Its example is "Fourier decay ⇒ bound" invoked for a pointwise estimate, when the decay theorem needs curvature and only averaged curvature is available.